**Q: I don't live in the US. Am I right that the Audible connector in Claude might send me to a different store, and that some books may not be available to me?**

That's correct on both counts. The Claude marketplace listing for the Audible connector, which supplies audiobook recommendations and previews from Audible, carries a note for people outside the United States: "results may redirect you to your local marketplace." The wording is "may," so a redirect is possible for non-US users but isn't stated as certain. The same note adds that audiobook availability varies by region, meaning the audiobooks on offer are not the same everywhere.